**Q: Checking my understanding: with a mailbox connected, invoice-chase reminders that aren't for PayPal or Stripe invoices end up in my email drafts?**

Yes. The invoice-chase skill in Anthropic's Small Business plugin routes reminders by where the invoice originated. PayPal-originated invoices send directly through PayPal, with your approval. Stripe invoices use Stripe's own reminder, also with approval. Everything else is queued as a real draft in your Gmail or Microsoft 365 mailbox. With no mail connector, the reminder comes back as copy formatted to paste. The skill regards queued drafts as better than handing back text, because they land in the drafts folder where the owner already works and keep the thread history intact.